Sessions in Claude Managed Agents point at your own infrastructure the same way they point at a cloud container: through `environment_id=env_...`. Three things come before that final step. The `env_...` ID results from creating an environment whose config is `{type: "self_hosted"}`. An environment key is then generated in the Console. Finally a worker, the process that polls for work and executes tools, is started with `ant beta:worker poll` or `EnvironmentWorker.run()`. Together these four steps produce a working self-hosted sandbox.